# How to handle a Compliance API delete that did not run

Two Compliance API deletes can return a 503 of type `overloaded_error` with a code in `error.details.error_code`:

* `DELETE /v1/compliance/apps/projects/{project_id}` on a project in the new projects experience
* `DELETE /v1/compliance/apps/chats/files/{claude_file_id}` on one of that project's files

**Step 1: read the code.** The code `deletion_not_run` comes with "The delete was not run, and nothing was deleted." The code `organization_data_location_unknown` comes with "Anthropic cannot establish where an organization's data is stored, so nothing was deleted."

**Step 2: read `x-should-retry`.** A value of `true` means you should retry with exponential backoff, and the condition can last for a while. A value of `false` means a retry would return the same response, so stop. For `organization_data_location_unknown` the header is `false` every time.

This Python function takes a response object from the `requests` HTTP library:

```python
NOT_RUN = {"deletion_not_run", "organization_data_location_unknown"}

def next_step(response):
    if response.status_code != 503:
        return "other"
    details = response.json()["error"].get("details") or {}
    if details.get("error_code") not in NOT_RUN:
        return "other"
    if response.headers.get("x-should-retry") == "true":
        return "retry with exponential backoff"
    return "stop"
```

**Step 3: do not assume the project is intact.** "Nothing was deleted" describes only the request that failed. A previous call for the same project may have removed some of its sessions, or may already have deleted the project, so check its state.

**Step 4: escalate if needed.** When the content still has to be deleted, contact your Anthropic representative and supply the `request-id` response header.